HTTP status 400 is the Claude API's reply to a tool loop whose history contains thinking blocks that were edited or rebuilt. Thinking blocks are the parts of a response that hold Claude's reasoning. Anthropic's inventory agent tutorial stays clear of the error by passing the untouched `response.content` as the content of the `"assistant"` message, and by doing so before the tool result is added. In Python, where `results` holds the tool result blocks:

```python
messages.append({"role": "assistant", "content": response.content})
messages.append({"role": "user", "content": results})
```